If Claude Fable 5.2 refuses a request and the caller has not opted in to fallbacks, the request just ends there. For that reason, newly written `claude-fable-5-2` code should opt in as a matter of course. Doing so means using the beta messages call, sending the beta header `server-side-fallback-2026-07-01`, and including the server-side `fallbacks` parameter. In Java it looks like this:

```java
// com.anthropic.models.beta.messages.MessageCreateParams
MessageCreateParams params = MessageCreateParams.builder()
    .model("claude-fable-5-2")
    .maxTokens(16000L)
    .fallbacksDefault()
    .addBeta(AnthropicBeta.SERVER_SIDE_FALLBACK_2026_07_01)
    .addUserMessage("Hello")
    .build();
```